Follow-up requests that keep coming back refused can trace to a single earlier exchange. If a safety classifier stopped one streamed Claude response and the app left that turn in the messages it resends, the same model goes on refusing later requests. The behavior lasts while the turn is present. The remedy in the Claude API is to treat removal of the declined turn from the conversation history as part of handling every streaming refusal.